**Q: We're planning a webinar tool on Zoom RTMS. I figured we'd get every attendee's stream plus the Q&A and poll data. Is that how it works?**

That plan expects more than RTMS offers for webinars. According to the RTMS webhooks reference in the Zoom plugin from Anthropic's knowledge-work-plugins repository, Q&A and polls are not exposed via RTMS.

What you receive also depends on the participant's role. Full audio/video streams are available for panelists. Attendees are view-only participants, and their individual streams may not be available. Practice sessions are a separate case: the plugin's reference lists them as not documented for RTMS, which says nothing either way about whether they work.